**Q: With two prompts in a Claude Message Batch, surely the first result line belongs to the first prompt? My Rust test passed that way.**

A passing run proves nothing here. Message Batch results arrive in any order, so position doesn't tell you which request a line answers. In the Anthropic Rust SDK you attach an identifier of your own when building each request and read it back from each result line:

```rust
let request = BatchCreateRequest::builder().custom_id("request-1").params(params).build();

// after the batch has ended
let mut results = batches.results(&batch.id).await?;
while let Some(line) = results.try_next().await? {
    let id = line.custom_id; // which request this result answers
}
```

`params` is the request's `BatchCreateRequestParams`, and `batches` is `client.messages().batches()`. Change the test so that it looks up the expected prompt by `line.custom_id`.